**Q: We just got our Claude API organization set up as HIPAA-ready. I was planning to upload documents with the Files API and run them through the Batch API overnight. Any problem with that?**

Yes, neither one will be usable. On a HIPAA-ready Claude API organization, five features fall outside Anthropic's Business Associate Agreement (BAA) and are also not accessible to HIPAA-ready API users: the Batch API, the Files API (beta), the Skills API (beta), Code Execution and Web Fetch. These are blocked outright, which is stricter than a feature that works but lacks coverage. The Messages API is covered as an Eligible Service under the BAA, so design around it, using only the Messages API features that Anthropic lists as covered.